**Q: How does a Sentry error actually turn into a Claude session in the Sentry autofix quickstart? I'm trying to picture the moving parts.**

The quickstart, at `managed-agents/sentry-autofix` in the GitHub repository `anthropics/claude-quickstarts`, is a long-running Node server built on the Hono framework. Sentry sends a signed `issue` / `created` webhook to `/webhooks/sentry`. The file `src/app.ts` runs an HMAC check on the signature and accepts only `issue.created` deliveries. It hands the issue to `src/fixer.ts`, which starts one Claude Managed Agents session for that issue. The same path also runs from the command line with no webhook, given the issue's short ID:

```bash
npm run fix -- SHOP-1A
```